Every Monday a Claude Cowork scheduled task is supposed to email Marguerite's volunteers their shifts. Since she set her email-sending tool to "Always ask," which makes Claude ask before each use, some runs sit waiting for her and others finish without sending anything.

That is expected: a scheduled task needing an "Always ask" tool may wait for an answer or complete without the tool. Marguerite can let this one task use the tool without asking:

1. On the web or in Claude Desktop, click "Scheduled" in the left sidebar.
2. Open the task and edit it.
3. Set its approval mode to Manual.
4. When Claude asks, choose "Allow for all scheduled runs."

"Always ask" is rolling out gradually on Pro, Max, Ultra, Team, and Enterprise plans.